Everyone in the organization can see tag names and values once tags exist in Claude Enterprise. If a client-matter number or charge code is used as a tag value, for example, that value is visible to all members of the organization. Anthropic states this visibility rule for Project tags, its feature that lets eligible Claude Enterprise organizations tag projects, chats, and sessions with codes they already use.